**A finance question about the top model's bill**

Running every step of a patent-landscape research pipeline on the strongest model gives good reports and an uncomfortable invoice. The startup's finance lead asks whether the quality can be kept at a lower price.

The Claude advisor tool (beta, header `advisor-tool-2026-03-01`) is built on that trade. A cheaper executor model does the work and consults a more intelligent advisor model for strategy. Quality comes close to what the advisor model would reach alone, while most tokens are generated at the executor's rates.

Two cautions belong in the answer to finance. First, the benefit narrows as the executor's capability approaches the advisor's, so an already strong executor gains less. Second, results are task-dependent. The team should run its own patent jobs with and without the `advisor_20260301` entry in `tools`, and compare cost and quality on that workload before committing.